**Does a script that only calls organization routes need a workspace?**

No. On Claude Models on Google Cloud (Anthropic managed), organization-level routes, user profile routes and anything under `/v1/compliance/` require no workspace ID. Adding a Messages API call to that script changes things, because the beta SDK client raises an error when the workspace ID is missing and no base URL has been set. Provide the ID, which starts with `wrkspc_`, when creating the client or through `ANTHROPIC_GOOGLE_CLOUD_WORKSPACE_ID`.